`global.anthropic.claude-opus-4-5-20251101-v1:0` is the model ID for Claude Opus 4.5 on Amazon Bedrock. Bedrock serves this model on the `bedrock-runtime` endpoint, which is the endpoint of the InvokeModel and Converse APIs.

```
global.anthropic.claude-opus-4-5-20251101-v1:0
```

This Bedrock-style ID differs from the Claude API ID for the same model, `claude-opus-4-5-20251101`: it adds the prefix `global.anthropic.` and the suffix `-v1:0`.